Suppose an application built on Claude Sonnet 5.6 changes an earlier message in a conversation, then resends the history together with the thinking blocks (the model's thinking content) from previous responses. That request can fail with a 400 error. Two conditions combine here: prior turns were edited, and thinking blocks were passed back to `claude-sonnet-5-6`. Anthropic explains the reason for the error under the name preserved thinking.